The base `anthropic` package, which is the Anthropic Python SDK, already contains support for Microsoft Foundry. Other cloud integrations are installed as pip extras, the optional add-ons written in brackets, such as `anthropic[bedrock]` for Amazon Bedrock. Foundry needs no such addition, and the plain install command is enough:

```bash
pip install anthropic
```